Four multiple-choice questions at most, each with a first option marked "(Default)", are how a Claude API developer sets the limits for latency work: cost per task, quality, the latency metric and the percentile of requests. The wording is fixed, and the developer sees the set once. It is skipped for someone who wants documentation only or has gone away. The `/claude-api latency-optimize` workflow delivers all of these questions in one call to the `AskUserQuestion` tool.